**Keeping managed MCP connectors available in Claude Desktop after October 7, 2026**

A managed connector with an invalid entry was to become unavailable, until rewritten, after October 7, 2026, 12:00 PM Pacific Time. Valid entries needed `transport: "http"`, `"sse"` or `"stdio"` unless they were built-in servers; built-in Microsoft 365 or GitHub entries took no `transport`. Both `source` and `transport: "builtin"` had to go. `scope` replaced `scopes`, and `azureCloud: "us-gov-high"` replaced `authorityHost` for GCC High tenants. `oauth` had to be `true` or an object, not a number or string, with `oauth.scope` as one space-separated string instead of a list or `oauth.scopes`. Claude Desktop v1.40609.0 (2026-08-27) set these third-party (3P) rules for `managedMcpServers`.